Minutes before a planning meeting, a head of support wants to know what customers have said about the onboarding flow and which planned features relate to it. The information sits in her company's product management system, and she would rather ask for it in ordinary words than dig through it by hand.

Her company uses Productboard, where teams capture customer feedback, plan features and initiatives, and write specs. The Productboard connector listing in the Claude marketplace describes this use directly: "Ask a question in plain language, and Claude answers from your own product data." By the listing's account, she can phrase the question as she would to a colleague, and the answer draws on what is recorded in Productboard.

Two conditions apply. Claude sees only what she can see in Productboard, and a workspace admin needs to have turned on MCP access first.